Ad platforms express budgets per day, but business owners think about what they pay per month. To close that gap, a proposed change is converted to monthly amounts, with daily and monthly both shown when the difference is meaningful. In one example from Anthropic's small-business plugin, a daily budget rising from USD 60 to USD 75 is presented as USD 1,840 a month becoming USD 2,300 a month. Percentages are allowed only next to real dollar figures, never instead of them. These formatting rules come from the ad-manager skill's Change Playbook.